**New here, sorry if this is obvious. If I go with the cheaper Max plan instead of Ultra, do I miss out on Claude Code?**

You don't. Anthropic's October 30, 2026 changelog entry says both of these Claude plans include Claude Code, and both also come with priority access to new models and features and with monthly API credits. The differences it lists are price and usage. Max is $100 a month with five times the Pro plan's usage every five hours and every week. Ultra, formerly Max 20x, is $200 a month on the web with 10 times Pro's usage every week.